`tools.custom.permission_policy` gives the permission policy for a custom tool in the `anthropic_beta_bedrock_agent` data source, the Anthropic Terraform provider's representation of a Managed Agents agent on Amazon Bedrock. This read-only attribute can be absent when no policy was set, and its absence means `always_allow`. The nested attributes defined under it are `always_allow`, `always_ask` and `auto`. The provider is in public beta.

```text
tools.custom.permission_policy
  always_allow  (Attributes)
  always_ask    (Attributes)
  auto          (Attributes)
```